Two engineers at a travel company are hunting for seconds in their Claude API services and wonder whether to force JSON replies everywhere. One service answers in free text that opens with an explanation and must be parsed. The other records each decision by calling a custom tool with fixed arguments.

Structured outputs, which constrain the response to a JSON schema sent in `output_config.format`, fit the first service. When a free-text answer would come with a preamble or need parsing, a schema removes the preamble and the retries for unparseable output. The schema should stay stable, because a changed or rarely used one makes the request wait while the API converts it into rules.

The second service gains nothing. It resembles the desk agent in the Claude Cookbook's latency guide, which already answers through a custom tool that constrains its output like structured outputs, so a schema would save it nothing.